**How to Get Oriented on the MCP Tool Annotations Interest Group**

These steps suit a server or client author who wants to follow the Model Context Protocol (MCP) discussion on tool annotations, the hints such as `readOnlyHint` and `destructiveHint` that describe a tool.

1. **Read the motivation.** The MCP blog post "Tool Annotations as Risk Vocabulary" explains why the Tool Annotations Interest Group's work exists. It is at https://blog.modelcontextprotocol.io/posts/2026-03-16-tool-annotations/.

2. **Find the repository.** The group's home on GitHub is the experimental repo `modelcontextprotocol/experimental-ext-tool-annotations`. Implementation work may be explored there, but building SDK features or reference implementations is not the group's primary purpose.

3. **Pick a question your experience speaks to.** If you maintain a server or a client, one open question is aimed squarely at you: are more static annotations worth standardizing, and which of them would help server authors and client authors alike? If your product asks people to approve actions, look at another open question, which is how annotations should interact with trust, security and human-in-the-loop requirements.

4. **Bring a real use case.** The group collects use cases from server authors, client authors and host applications, and it has a Discord channel, #tool-annotations-ig.

5. **Set expectations.** The group issues recommendations only. Changes to the specification are made through the SEP process.